Ken, a backend developer, switched between several Claude models during the week and kept rough notes in a text file to work out which family of models took up most of his usage. The notes were never complete.

His company ran Claude Desktop as a third-party (3P) deployment, and the `/usage` card was the place to look instead. Claude Desktop v1.18286.0 (2026-07-02) added three things to that card for 3P deployments: a usage breakdown by model family, source attribution, and usage tips.

After the update Ken opened the `/usage` card and read the breakdown by model family, which answered the question his text file was meant to answer. The source attribution and the usage tips were on the same card, so he stopped keeping notes by hand.